**Making sure the uploaded file is the one the tool uses**

A staged file that the upload URL can still overwrite might change after an MCP connector inspects it. On Claude's second call, the server therefore makes a per-call copy in staging, out of the target's reach, and uses only that copy afterward. For every file given a target, it asks storage whether the file arrived and compares sizes. Byte inspection follows for tools that restrict file types, and digest verification for schemas that require `digest`. Any failure stops the tool from running and produces a result with `isError: true`. This is step three of finishing an upload in the experimental MCP File Uploads and Downloads extension.